**GitHub token for a repo mounted in a Managed Agents session: what scope? The agent only reviews code.**

Use a fine-grained token with the minimum permissions, and skip write access, which you should grant only if the agent must push. In Claude Managed Agents (beta), code in the sandbox can fetch from and push to the mounted repository with that token for the whole session, so the token's permissions are what hold it back.

Apply the same reasoning to any key stored in a vault. The agent can do anything the key allows, so go to the service that issued it and grant only the permissions the agent needs.